# Glossary: Go Types Behind an MCP-Connected Managed Agent

Claude Managed Agents is in beta, and the Go SDK (`github.com/anthropics/anthropic-sdk-go/v2`) exposes it under `client.Beta`. An agent is a persistent configuration that is created once and referenced by ID, and a session is started against an agent that already exists. The entries below define the types that appear when an agent uses an MCP server.

**`anthropic.BetaManagedAgentsModelConfigParams`** is the type of the `Model` field in `anthropic.BetaAgentNewParams`. Because it is a struct, the model name is assigned to its `ID` field. An agent named "GitHub Assistant" sets `ID: "claude-opus-5-6"`.

**`anthropic.BetaManagedAgentsURLMCPServerParams`** is the element type of the `MCPServers` slice. One value describes one server through a `Name` and a `URL`. It carries no authentication, since that belongs in a vault.

**`OfMCPToolset`** is the variant of `anthropic.BetaAgentNewParamsToolUnion` that brings an MCP server's tools into the agent. Its value is a pointer to `anthropic.BetaManagedAgentsMCPToolsetParams`.

**`MCPServerName`** is the field of that toolset struct that selects a server by name. The address is not repeated there and remains in the `MCPServers` entry.

**Vault** is the term for the object that contains credentials for the MCP server URLs an agent declares.

**`VaultIDs`** is the `[]string` field on `anthropic.BetaSessionNewParams` that attaches vaults to a new session. A single vault is written as `[]string{vault.ID}`, and more IDs can be listed.

The agent-side terms fit together like this:

```go
params := anthropic.BetaAgentNewParams{
    Name:  "GitHub Assistant",
    Model: anthropic.BetaManagedAgentsModelConfigParams{ID: "claude-opus-5-6"},
    MCPServers: []anthropic.BetaManagedAgentsURLMCPServerParams{{
        Name: "github",
        URL:  "https://api.githubcopilot.com/mcp/",
    }},
    Tools: []anthropic.BetaAgentNewParamsToolUnion{{
        OfMCPToolset: &anthropic.BetaManagedAgentsMCPToolsetParams{MCPServerName: "github"},
    }},
}
```